**Many documents, one story, lots of charts**

Omar, a solutions engineer at a manufacturing software company, needs a deck that combines discovery call notes, the customer's request for proposal (RFP) and two past proposals. Several slides need charts. On earlier projects he lost whole afternoons fixing layouts and making sections written from different documents read as one argument.

A higher effort level in Claude helps with this kind of synthesis. Omar raises it in the model menu before asking for the deck. The higher setting gives Claude time to plan how the pieces from each document fit together into a cohesive narrative. Claude also reasons more carefully about visual hierarchy and slide structure, which leaves Omar less layout and formatting work afterward.

The difference in polish is noticeable for decks with data visualizations or complex information, which describes his project.